Nine hundred bakeries, cafés and food trucks use a menu-translation feature, and its developer dreads vetting each one before switching on added safeguards. The feature runs on Claude Platform and is classified as a non-promptable offering.

Most of that vetting isn't required. On Claude Platform, a non-promptable offering can serve all of its end customers, meaning the businesses that use it, with Enterprise Frontier Safeguards (EFS). The exception is narrow: only end customers who store their own safety data and review their own Safety Cases must be eligible. The developer identifies that group and checks eligibility for its members alone.

This holds on Claude Platform. For a non-promptable offering on a cloud platform, including Claude Platform on AWS, the company asks its account team which requirements apply before creating any user profiles.